Feedback on a founder's business plan raises two problems. The risks section lists three risks but ignores that a few customers supply most of the revenue, and "active user" appears throughout without a definition, sometimes under other names.

Claude for Word, Anthropic's add-in for Microsoft Word on Pro, Max, Team, and Enterprise plans, can be asked both to add new content and to standardize terminology. For the gap, the founder writes: "Add a fourth risk addressing customer concentration." For the wording, the founder points Claude at the term and writes: "Define this term and use it consistently throughout."

The second request can touch many paragraphs, so tracked changes mode is useful: every edit lands as a revision to accept or reject in Word's native review pane. The founder reviews each one before accepting it.